**`keepAwakeEnabled` in Claude Desktop**

`keepAwakeEnabled` is a setting that Claude Desktop v2.7032.0 (2026-09-22) added for third-party (3P) deployments. When it is set to `false`, Claude never keeps the computer awake. The keep-awake switches are also hidden in three places: Settings, the Scheduled page and the Code tab. The setting does not turn off scheduled tasks, which themselves stay on.